"What would we even look for?" asks the tech lead of a shipment-tracking startup, staring at a blank checklist for auditing agent behavior. She also wants every reported problem to arrive with proof and a next step, since her last audit produced only vague warnings.

Risk detection on a self-hosted Claude Managed Agents server already covers a number of risk categories. They include data exfiltration, credential misuse, prompt injection, and sandbox escape. When a check turns something up, the finding has three parts: what the agent did, the evidence, and a recommended fix. Her team can turn risk detection on for its agents, run a first check, and work from those findings. The reviews are calls to Claude Haiku 5.5, which can flag a session by mistake, so the evidence deserves a read before anyone applies the fix.